**Where to set `outputStyle` when local settings aren't loaded**

The `outputStyle` key selects a Claude Code output style, and it works in any settings file the session actually loads. For a session whose setting sources exclude `local`, put it in a file such as the project's `.claude/settings.json` or `~/.claude/settings.json`. In the TypeScript Agent SDK, set `outputStyle` inside the inline `settings` object instead. Alternatively, add `local` to the session's setting sources and switch the style again.

```json
{ "outputStyle": "<style>" }
```